**New to this. What do I need in place before Claude Tag can work our IT help channel?**

There are two connections to make and one job to assign. First, connect the IT knowledge base to the channel, since that is what Claude Tag answers from. Second, connect the ticket queue to the channel, which is where Claude files requests that need the owner; filing requires write access for the ticketing tool. Then give Claude Tag the job as a standing responsibility, meaning an ongoing duty in the channel that applies to new requests as they arrive. If you also want Claude to respond to posts that don't tag it, have proactive replies turned on.